**Q: Where's the switch for choosing automatic or manual prompt caching in the Claude Messages API? I can only find one field.**

That one field, `cache_control`, handles both modes, and its position in the request decides which you get. At the top level of a Messages API request, beside `model` and `messages`, it turns on automatic caching: the system places the cache breakpoint (the point where the cached prefix ends) on the last cacheable block. Attached directly to individual content blocks, `cache_control` creates explicit cache breakpoints, which give you fine-grained control over exactly what gets cached. The top-level form looks like this in the Python SDK:

```python
client = anthropic.Anthropic()

response = client.messages.create(
    model="claude-opus-5-6",
    max_tokens=1024,
    cache_control={"type": "ephemeral"},
    messages=[{"role": "user", "content": "Summarize the plot of Emma."}],
)
```